Tomás, a DevOps engineer at an asset manager, has been told to get the ledger-reconciliation agent from Anthropic's anthropics/financial-services repository running, and he wants to know how many steps he must wire up by hand.

One script handles the deployment. From the `managed-agent-cookbooks` directory he runs it with the agent's slug, which is its directory name:

```
../scripts/deploy-managed-agent.sh gl-reconciler
```

The script does three things. It uploads the skills, creates the leaf workers (the subagents that the main agent calls), and calls `POST /v1/agents` on the Claude Managed Agents API with the resolved config.

Two files that ship with every template help him afterwards. `steering-examples.json` holds examples of steering events, the instructions sent to an agent's session. A per-agent README covers the agent's security tier and its handoffs.